`report:read:admin` is a classic Zoom OAuth scope described as "View report data" in the scopes reference bundled with the Zoom plugin's oauth skill, in the anthropics/knowledge-work-plugins repository. For meetings, its associated APIs are Get meeting reports, Get meeting detail reports, Get meeting participant reports, Get meeting poll reports, Get meeting Q&A report and Get meeting survey report. The scope also lists Get a meeting activities report and Get history meeting and webinar list.